**Getting the session's secret into the script's environment**

The secret that Anthropic issues for a session isn't among the variables that `ant beta:worker poll --on-work` sets for a Claude Managed Agents (beta) spawn script. It comes as a field of the claimed work item, which the script receives on standard input in JSON form. Parsing that JSON is why the host running the poller must have `jq` installed. The script stores the value in `ANTHROPIC_WORK_SECRET` and exports it for that session's sandbox:

```bash
#!/bin/bash
ANTHROPIC_WORK_SECRET="$(jq -r '.secret // empty')"
export ANTHROPIC_WORK_SECRET
```